Conference organizers feed several thousand talk proposals through a single Claude request apiece. That request must summarize the abstract, assign a track, rate the audience level and draft a reply to the speaker. Across the full batch, the results vary: some skip the rating, and others blend the summary into the reply.

Prompt chaining is the Claude Platform technique for a complex task like this. Chaining means breaking the task into smaller, consistent subtasks so that each prompt covers a single one. Doing so reduces inconsistency errors across scaled workflows.

The developer replaces the combined request with four prompts:

1. Summarize the abstract.
2. Assign a track.
3. Rate the audience level.
4. Draft the reply to the speaker.

Every proposal passes through the same four prompts, and none of them asks Claude to juggle more than one subtask.